Zapier for Customer Support is a plugin listed in the Claude marketplace, at claude.com/marketplace/plugins/zapier-for-customer-support. Its job is working the support queue, meaning the stream of customer tickets waiting for an answer. The listing names five help desk tools that it covers: Zendesk, Freshdesk, Help Scout, Intercom and Front. The plugin reaches these tools through Zapier.